A site reliability engineer is tracing why a Claude Code session reached a wrong conclusion about a vendor's API. He wants his traces to show what the web search, the page fetch and the internal ticketing tool actually returned. So far he has been rerunning each call by hand to see its output.

Claude Code's OpenTelemetry export can carry that content. Version 2.1.283, released September 25, 2026, added the outputs of MCP tools, WebFetch and WebSearch to the `tool.output` span event. The addition applies when an environment variable is set:

```bash
export OTEL_LOG_TOOL_CONTENT=1
```

His ticketing tool is an MCP tool, so all three kinds of result are covered. He sets the variable, reproduces the session, and reads the returned content from the `tool.output` events in his traces.